**Q: Could you show a real hookify rule that looks at both which file is edited and what goes into it?**

The writing-hookify-rules skill in Anthropic's hookify plugin has two. The first, `warn-env-file-edits`, fires when `file_path` regex-matches `\.env$` and `new_text` contains `API_KEY`:

```markdown
---
name: warn-env-file-edits
enabled: true
event: file
conditions:
  - field: file_path
    operator: regex_match
    pattern: \.env$
  - field: new_text
    operator: contains
    pattern: API_KEY
---

You're adding an API key to a .env file. Ensure this file is in .gitignore!
```

The second catches console.log in TypeScript files. It uses `regex_match` twice, pairing `file_path` matching `\.tsx?$` with `new_text` matching `console\.log\(`. In both rules, every condition has to match before the message appears.